Suppose a Claude API agent should begin dropping tool results past 30,000 input tokens, retain 3 tool uses, remove no fewer than 5,000 tokens per pass, and leave web search alone. Those four wishes map to `trigger`, `keep`, `clear_at_least` (optional) and `exclude_tools`. In Python the edit looks like this:

```python
{
    "type": "clear_tool_uses_20250919",
    "trigger": {"type": "input_tokens", "value": 30000},
    "keep": {"type": "tool_uses", "value": 3},
    "clear_at_least": {"type": "input_tokens", "value": 5000},
    "exclude_tools": ["web_search"],
}
```

It belongs in the `edits` list of `context_management` and configures tool result clearing, a beta context editing strategy (header `context-management-2025-06-27`).